**Clear vocabulary, heavy paragraphs**

A reviewer reading a report from Claude Fable 5.1 may find hardly any stock phrases and little jargon left unexplained, yet still face long sentences packed into large blocks of text. Both observations match the model's known writing behavior. Compared with Claude Fable 5, the newer model sometimes extends its sentences and breaks paragraphs less often. The trait is called writing density.